**`max_tokens` cut Claude off mid tool call, so I dropped that response. My last user message still has my answer to `wait`. Delete it?**

Keep it. With async tools on the Claude Messages API, leaving a response out makes your last `user` message the end of `messages`, so a new result goes there. Its other blocks stay untouched, including the answer to the wait tool call, which records how that wait ended.

Only the block for the same call changes, since a message allows one result per call. If job 12's first `status: "running"` result drew an empty response and the job then finished, the message becomes:

```json
{
  "role": "user",
  "content": [
    { "type": "tool_result", "tool_use_id": "toolu_01", "content": "Job 12: 227 passed, 1 failed: test_login" }
  ]
}
```

Requests that send `thread` have extra limits to check before editing an earlier message.